Mei inherited a Python expense agent and has been asked to move it to the Claude Agent SDK. Some submissions end in an exception instead of an answer, and she wants to understand those checks before she replaces them.

They are guardrails from the OpenAI Agents SDK (`openai-agents` 0.9.3). `@input_guardrail` validates the user's message and runs concurrently with the agent, while `@output_guardrail` validates the agent's final answer. Both kinds are registered on the `Agent`, as in `input_guardrails=[has_dollar_amount]`:

```python
@input_guardrail
def has_dollar_amount(ctx, agent, user_input: str) -> GuardrailFunctionOutput:
    has_amount = bool(re.search(r"\$\d+", user_input))
    return GuardrailFunctionOutput(
        output_info={"has_amount": has_amount},
        tripwire_triggered=not has_amount,
    )
```

A return value with `tripwire_triggered=True` blocks the run and raises `InputGuardrailTripwireTriggered`, or the output variant for an output guardrail. In the Claude Agent SDK, Mei turns each of these into a plain function that her own run function calls.